**Q: I keep hearing about Claude Academy. What is it, and what does it cost to look around?**

Claude Academy is Anthropic's home for learning. It offers structured courses and tutorials on AI and on Claude, and it is free. You can browse the catalog without signing in at all, so there is no need to create an account just to see which courses exist. Signing in matters later, once you start a course: a free Claude account is what saves your progress and lets you earn completion badges.